No money is transferred, no payment is made and no spending changes on an advertising platform when Claude does marketing budget planning through this connector. What Claude can do is forecast outcomes, set budget scenarios against one another, create scratch optimizations and, on request, save a plan under a name. Those abilities and that limit come from the Claude marketplace listing for the Lifesight connector.